**Pull request description: collect timing data for our two Claude API paths**

*Summary.* This change prepares the property-listing service for latency work. It alters no prompts, models or request parameters.

*Background.* The service calls the Claude API from two places. The editor rewrites a listing while an agent waits at the screen, and a nightly job regenerates descriptions for the whole catalogue.

*What changes*

1. The editor already logs a timestamp and the `usage` object for every call. A new script groups those records by task, so that all the calls behind one rewrite are rolled up into one row. Existing logs are the cheapest latency evidence there is, and reading them is unbilled.
2. Extra timing code for the editor goes into the runner of our eval, the test set that checks answer quality.
3. The nightly job has no logging of its own, so its timing code sits behind a flag.

*Why the script prints two tables.* An interactive path and a nightly job are different kinds of traffic. Each one gets its own profile, its own ranking of candidate changes and its own report. A single average across both would mislead, because it describes neither the agent at the screen nor the catalogue run.

*What this does not include.* There is no timed baseline run here. Of the three sources of evidence (logs, code and a baseline run), it is the only one that is billed, which makes it the costliest. Logs and code can both be examined with no API spend, so we start with those and will ask for approval separately before timing a baseline.

*For reviewers.* Please check that calls are assigned to the correct task, and that no record from the nightly job lands in the editor's table.